**Q: Quick way to have Claude Code call one tool on my MCP server from the terminal, without an interactive session?**

Use `claude -p`, the Claude Code command that sends one prompt and prints the answer. Assuming you've added your server under the name `authtest` and it has a public tool called `list_products`, run:

```bash
claude mcp add --transport http authtest http://localhost:3000/mcp
claude -p "List the products from the authtest server." --allowedTools mcp__authtest__list_products
```

Swap in your own server URL and tool name. If the server uses lazy authentication, where sign-in is requested only when a protected tool is called, Claude reports the products and no sign-in prompt appears, since `list_products` is public. You need Claude Code installed and signed in first.